After an afternoon of building a financial model with Claude for Excel, an analyst named Yusuf starts writing a long paragraph that describes the tabs, assumptions, and headline results. He plans to paste it into PowerPoint before asking for a summary deck.

He can skip the paragraph. In cross-app mode, which links the Claude add-ins for Excel, PowerPoint, Word, and Outlook, Claude carries relevant context between apps automatically, with no copying and pasting. Because he has been building the model in Excel, Claude already understands its structure and key outputs when he asks for a summary deck or an investment memo. Yusuf keeps the workbook open and opens the presentation or Word document himself, since Claude cannot create or open files directly. "Let Claude work across files" needs to be on in each add-in's Settings, and he must be signed in with his Claude account on a paid plan.